**Four Python modules or one published library**

`base64`, `hashlib`, `hmac` and `time`, all from Python's standard library, are enough to authenticate the requests that Anthropic sends through Inference hooks. A team that prefers ready-made code can pick up one of the verification libraries that the Standard Webhooks project offers for most languages. Either way the check lives inside a process that stays up and listens over HTTPS, unlike a script that makes a single request and exits. That process is the AI security server of a Claude Enterprise organization, the only kind of organization with access to the feature.